The Anthropic Terraform provider uses the environment variables `ANTHROPIC_API_KEY` and `ANTHROPIC_AUTH_TOKEN` first, ahead of a profile. Its README therefore tells anyone who authenticates with a profile to unset both variables. The profiles it describes are a workload identity federation profile for pipelines and a profile from an `ant` CLI login at a terminal.